**Tokens on one device stop after a Claude sign-in on another**

A person signs in to an app on a laptop, then later on a second computer, using the sign-in with Claude beta. The laptop's refresh token fails from the moment of the second code exchange, and its access token follows within a few minutes. This is the rule that a new sign-in can end earlier tokens. It applies when the two sign-ins both include the `offline_access` scope and request nothing beyond sign-in scopes.